**Q: We already have written procedures, they just lack any guidance for when things break. I assume the runbook skill in Anthropic's Operations plugin is only for writing brand-new documents?**

No, improving an existing procedure is one of its stated uses. The skill's description in anthropics/knowledge-work-plugins names four situations. The first is documenting a task that on-call or ops staff need to run repeatably. The second is turning tribal knowledge, the know-how that lives in people's heads, into exact step-by-step commands. The third matches your case: adding troubleshooting and rollback steps to an existing procedure. The fourth is writing escalation paths for when things go wrong. You invoke it with `/runbook` and the name of the process.